`read:claude_code_managed_settings` is an Enterprise Admin API key scope for the Claude Code Managed Settings API, which is in beta. It reads whether managed settings apply organization-wide or by group, the group order, each group's settings, and the default settings for everyone else. `write:claude_code_managed_settings` changes the organization-wide or by-group choice and the group order; creates, replaces and deletes each group's settings; and sets, replaces and clears the defaults. Both act only on the organization where the key is created.